If one poll ends at `2026-04-20T08:00:00Z`, the following poll should begin at exactly that timestamp, so the two ranges meet without skipping or repeating time. In Anthropic's Compliance API Activity Feed, this means copying the earlier `created_at.lt` upper bound into the later `created_at.gte` lower bound. The new upper bound must trail the present by 1 minute or more, the time activities take to become queryable, though Security posture activities can exceed it.